**Why a captured session ID can be `undefined` or `None`**

An empty session ID variable after a Claude Agent SDK `query()` loop has two explanations. A connection or process failure produces no result message, which leaves `undefined` in TypeScript or `None` in Python. Alternatively, the code assigned the ID only on success and skipped an error result that did contain it. To avoid the second case, copy `message.session_id` on any result and test `subtype` afterwards. The Python form is `if isinstance(message, ResultMessage): session_id = message.session_id`.

```typescript
import { query } from "@anthropic-ai/claude-agent-sdk";

let sessionId: string | undefined;

try {
  for await (const message of query({
    prompt: "Analyze the auth module and suggest how to refactor it to use JWT",
    options: { allowedTools: ["Read", "Glob", "Grep"] }
  })) {
    if (message.type === "result") {
      sessionId = message.session_id;
      if (message.subtype === "success") {
        console.log(message.result);
      }
    }
  }
} catch (error) {
  console.error(`Session ended with an error: ${error}`);
}
```